The `self-hosted-2026-12-01` beta can be refused by self-hosted Claude Managed Agents releases 0.17.0 and earlier. That makes it something to deal with in a rollback, the return to the release that ran before an upgrade. If the release that you're returning to is 0.17.0 or older, take the beta out of your clients, and make that change during the time that the clients are stopped.